**Clicking through the page is clumsy for my task. Can Claude just run some JS there?**

*It's a public product listing, nobody is signed in, and my executor can evaluate scripts.*

Your setup meets the conditions. The Claude API's browser use tool has a member tool called `javascript_exec`, which is off by default. Switch it on in the `tools` entry:

```json
{"type": "browser_toolset_20260801", "configs": {"javascript_exec": {"enabled": true}}}
```

Enable it only when your executor implements it and the task needs it. The firm limit concerns credentials: `javascript_exec` runs with the full privileges of the page, so it belongs only in sessions that hold no credentials. If your agent later works in a session that does hold them, leave this member off for that session.